**Q: For restricted data, does Anthropic's warehouse skill just have Claude refuse the request outright?**

No, the instruction is narrower than a refusal. Anthropic's warehouse skill skeleton, a placeholder version of its main data warehouse skill published on June 3, 2026, handles this in its Technical Execution Guide under the label "PII protection" (PII being personally identifiable information). The line reads: "for restricted data, return the SQL for the user to run themselves — do not return results". Claude therefore supplies the query text, and the user is the one who runs it. Restricted/PII requests are also among the red flags that the skeleton's Quick Start Workflow tells Claude to check for first.